Claude Fable 5.1 and Claude Fable 5 are covered for Messages API classifier refusals on every platform but one. A classifier refusal occurs when a safety check declines a request and returns a normal response with no answer or only part of one. The two models appear on Amazon Bedrock, Amazon Bedrock (bedrock-runtime), Claude Platform on AWS, Claude Models on Google Cloud and Microsoft Foundry (hosted on Anthropic), all with the status Available. The exception is Microsoft Foundry (hosted on Azure).